**Worked example: a support-ticket knowledge aggregator in CodeWords**

CodeWords, Agemo's Claude-based automation platform, can build a multi-source knowledge aggregator: an automation that combines data from several systems. Anthropic's case study gives one such scenario, in which data from Jira, internal documentation, Salesforce and Supabase is combined to answer support tickets directly in Slack. A non-technical user would reach that result in four stages, all inside a conversation.

1. **Description.** The user states in plain language which four systems hold the information and that support tickets should be answered in Slack.
2. **Interpretation.** CodeWords interprets the request. It combines Claude's code generation with surrounding context intelligence to understand what the user wants to build.
3. **Code generation.** The platform produces the necessary code. Its AI workflow builder is called Cody. Agemo chose Claude for its code generation capabilities, and co-founder Osman Ramadan said that by building the agentic architecture around Claude, the company designed Cody "to excel at producing clean, community-adopted code that aligns with our best practices."
4. **Deployment.** CodeWords deploys the code, again through the chat.

An aggregator like this one counts as a complex use case. For complex automations in general, the case study reports that build time with Claude dropped from 25 minutes to 6 minutes, and it explains the drop mostly by the smaller number of iterations needed to fix issues. Simple automations saw a decline from 11 minutes to 115 seconds.